Your server asks for a fresh login, and the person enters credentials for a second account they own with you, not the one whose email address matched their Claude sign-in. Don't link it. Had they logged in to the matching account, you would link that one and move on to your permission screen, with Claude's saved authorization request still in hand. This is how beta connector sign-up with Claude handles an email match that needs a login first.